# Troubleshooting: an MCP server sends no log or progress notifications

These entries apply to Model Context Protocol (MCP) clients on protocol version 2026-07-28, where both kinds of notification are requested through a request's `_meta` metadata object.

**Symptom: no `notifications/message` notifications arrive.**
Check the request for `"io.modelcontextprotocol/logLevel"`. Without that optional key, the server MUST NOT send any log notifications for the request, so silence is correct behavior. The client opts in by setting a level on the request, and this key takes the place of the former `logging/setLevel` RPC. Its value is a `LoggingLevel`: `"debug"`, `"info"`, `"notice"`, `"warning"`, `"error"`, `"critical"`, `"alert"` or `"emergency"`. These eight names map to the syslog severities in RFC-5424. Both the key and the `LoggingLevel` type are deprecated as of 2026-07-28 (SEP-2577) and remain in the specification for at least twelve months.

**Symptom: no `notifications/progress` notifications arrive.**
Confirm that `_meta` contains `progressToken`, which is how a caller asks for out-of-band progress updates. The token is opaque and is attached to any notifications that follow. Even with the token set, the receiver has no obligation to report progress, so missing updates do not prove a fault.

**Symptom: a validator rejects the token.**
A `ProgressToken` is a string or a number, as is a `RequestId`, the unique ID of a JSON-RPC request. The general `JSONValue` type is wider: it also admits boolean, null, `JSONObject` and `JSONArray`, none of which is a valid token.

These params opt in to both kinds of notification:

```json
{
  "_meta": {
    "progressToken": 7,
    "io.modelcontextprotocol/protocolVersion": "2026-07-28",
    "io.modelcontextprotocol/clientCapabilities": {},
    "io.modelcontextprotocol/logLevel": "warning"
  }
}
```